Turning a question about a repository into a displayed answer takes seven messages among four participants: User, Agent, GitHub MCP and GitHub API. After the user's query arrives, the agent opens a Docker connection to the MCP server and asks it for data. The server fetches from the API, the API returns data, and the results travel back to the agent, which shows the user an answer. This is the communication flow of the Observability Agent, a Claude Agent SDK recipe in Anthropic's claude-cookbooks repository.